Before storing a Claude API secret for Terraform, ask which code will be able to see it. On a runner, provisioners can read credentials from the environment, and so can external data sources and any other provider in that configuration. This is why a long-lived Anthropic organization admin credential stays off shared runners. Moving the secret into the configuration's `provider "anthropic"` block doesn't fix the exposure: text in that block is carried into plan files, so keys and tokens don't go there either.